**Our app has a "show reasoning" toggle. Is it safe to flip Claude's `display` setting partway through a chat?**

Yes. `thinking.display` in the Claude Messages API can differ from one request to the next. All it selects is the text placed in thinking blocks. What Claude generates, what you're billed, and the signature stay the same whichever value you choose.

Build the toggle around two caveats. First, `display` can't accompany type `"disabled"` or `"between_tools"`; either combination returns a 400 error, so strip the field in those modes. Second, switching the toggle on doesn't guarantee something to show. When Claude skips thinking on a request, the response has no thinking block at all, regardless of the `display` value, and your UI should handle that absence.